# Design note: running Claude Managed Agents tools inside our VPC

**Context.** We are building an agent on Claude Managed Agents (beta) that runs build scripts against services in our own VPC. In Managed Agents the agent loop runs on Anthropic's orchestration layer, while tools such as bash commands and file operations execute in a separate workspace. We want that tool execution on our infrastructure.

**Decision: a self-hosted sandbox.** This is the option for executing tools in one's own infrastructure or VPC. It has three parts:

1. An environment created with `config:{type:"self_hosted"}`.
2. The `ANTHROPIC_ENVIRONMENT_KEY`.
3. A worker process, started from an SDK with `EnvironmentWorker.run()` or from the shell with `ant beta:worker poll`.

**Memory.** The agent should carry notes about past builds from one session into the next. Memory stores provide that persistence. A store is attached to a session as a `memory_store` resource, and it supports preconditions, versions and redaction. On a self-hosted sandbox the SDK worker syncs a local copy of the store, so we will run the SDK worker. Memory store endpoints use the `agent-memory-2026-07-22` beta header, which the SDK sets on `client.beta.memory_stores.*` calls. Attaching a store is a session call and uses `managed-agents-2026-04-01`.

**Secrets.** The agent also calls our ticket API, which is not an MCP server and needs a key. The usual answer for a non-MCP API or CLI is an `environment_variable` credential in a vault (the Managed Agents credential store), substituted at egress. Self-hosted sandboxes are a case where that approach does not fit. We will expose the ticket call as a custom tool, so the key stays host-side with our application and only the tool result goes back to the session.